**Why a header can show up as `\ufeffContact Name`**

Excel places a byte-order mark (BOM) in the CSV files it saves. When such a file is read without accounting for the mark, the first header can appear as `\ufeffContact Name`, and a lookup for "Contact Name" fails. Opening the file with `encoding='utf-8-sig'` avoids the mismatch. The tres-import-contacts skill, part of the TRES Finance plugin for Claude Code, prescribes this setting when it parses CSV contact files using the `csv` module that ships with Python.